**Q: I assumed the options in an `AskUserQuestion` call always came with previews, but my TypeScript Agent SDK app never receives any. Is that a bug?**

That is the default behavior, because previews are opt-in. The SDK's `ToolConfig` type configures built-in tools, and its `askUserQuestion.previewFormat` field controls this feature:

```typescript
type ToolConfig = {
  askUserQuestion?: {
    previewFormat?: "markdown" | "html";
  };
};
```

Setting `previewFormat` does two things: it opts into the `preview` field on `AskUserQuestion` options, and it sets the format of that field's content, either `"markdown"` or `"html"`. While it stays unset, Claude does not emit previews. Pick whichever of the two formats your interface is built to display.